**`cacheScope` is a required field in SEP-2549**

`cacheScope` controls who may cache a Model Context Protocol (MCP) list or read response: `"public"` lets any client or shared intermediary cache and serve it to any user, while `"private"` limits caching to the requesting user's client. SEP-2549 (created 2026-04-09, Final) makes the field required because there is no safe default for older servers. The server must explicitly declare the intended scope to prevent unintended caching of user-specific data. As a finalized proposal, SEP-2549 is a historical record, and the current MCP specification is authoritative.